**Built-in agents and skill preloading**

Explore and Plan, like Claude Code's other built-in agents, don't preload skills. Preloading, which means loading skills when a subagent starts, is available only to custom subagents that users define themselves. A custom subagent is described by an agent markdown file in `.claude/agents`, and it names the skills to preload in that file's `skills` field.